**Q: So here's my situation: no template skills set up at all, just our branded PowerPoint file sitting in a folder. I assume `/one-pager` can't use that and I'm stuck with a generic look?**

No, a plain template file is supported. When no PowerPoint template skills exist, the `/one-pager` command in Anthropic's Investment Banking plugin (anthropics/financial-services repository) tells Claude to ask: "Do you have a branded PowerPoint template file to use? If so, provide the path. Otherwise I'll use a clean professional format." If you give the path, Claude analyzes the template's structure to understand its layouts and picks an appropriate layout for the one-pager content. The clean professional format is the fallback for when you have no file to offer.